**Where does a Claude Agent SDK session get its configuration from? I assumed it only used what I wrote in code.**

Your code is one of three inputs. A Claude Agent SDK session reads its configuration from settings files, from environment variables, and from the `options` object that you pass when the session starts. The `options` object is the part that lives in your code, while the other two come from outside it. If a session behaves in a way that your options don't explain, check the settings files and the environment as well. The model is one example: the `model` option, your settings, or your environment can each select it.